A designer who codes uses Claude Code from the terminal, the desktop app, and the cloud. She put `OTEL_RESOURCE_INCLUDE_HOST=1` in her shell profile, and only terminal sessions report her machine's name.

What starts the session decides where the variable must go. It requires Claude Code v2.1.326 or later and adds `host.name` and `host.id` to telemetry. A local session started by the desktop app gets some variables from the shell profile, but not this one, so it belongs in managed or user settings:

```json
{
  "env": {
    "OTEL_RESOURCE_INCLUDE_HOST": "1"
  }
}
```

For a Desktop SSH session, she sets the variable on the remote machine. Her cloud sessions are a different case: in an Anthropic-hosted environment, Claude Code doesn't add `host.name` or `host.id` at all.